**Q: When a user exits my React Native Zoom screen, I assume I should drop my listeners as well as leave the meeting. Correct? Anything else before I ship an update?**

Correct. The Meeting SDK React Native runbook in Claude's partner-built Zoom plugin says to leave the meeting and release SDK resources cleanly, and to remove listeners and subscriptions when the component or the app is torn down.

For shipping, the same step, which covers cleanup and upgrade posture, adds a release check. Zoom has quarterly version enforcement windows, and the runbook tells you to re-check them before you release updates to your app.